`managed-mcp.json` is a file an administrator can add to Claude Code, and version 2.1.326 changed what happens when it is added mid-session. The file may now apply at the next check. Open sessions must be restarted for it to apply in full. The same release added a message explaining why MCP servers stop loading when an administrator adds the file during a session.